**If I move Claude Code from latest to stable, will it just downgrade me?**

Not without asking, if you make the change in `/config`. When you switch the update channel from `"latest"` to `"stable"` there, Claude Code prompts you to either allow a downgrade or remain on the version you have. The question comes up because stable is typically about one week old. If you choose to stay, Claude Code sets `minimumVersion` for you, a key that stops background auto-updates and `claude update` from installing anything below that version. Switching back to `"latest"` in `/config` clears `minimumVersion`.